**A command pattern that never triggers a prompt**

A platform engineer named Sun-hee configured Claude Desktop to request approval for `curl` commands. On her test machines the commands run silently. Her company also deploys Claude Code managed settings, and some laptops are several releases behind.

Her entry lives in `builtinToolPolicy` (since 1.8089.0), which sets approval per built-in tool or rule in third-party (3P) deployments:

```json
{ "builtinToolPolicy": { "Bash(curl *)": "ask" } }
```

Rule-style entries like this one have two conditions. First, Claude Code managed settings usually win without `parentSettingsBehavior: merge`. A plain tool name like `Bash` still applies, so `"Bash": "ask"` is the broader option when merging isn't set. Second, older versions of the app drop these rules, and the tool then runs without a prompt. Sun-hee should update all devices before rolling out the rule, then check whether `parentSettingsBehavior: merge` is in effect.